A developer who wants to limit the hosts Claude reaches while searching the web or fetching pages has two APIs to choose from on Claude Platform. One route, the Messages API, carries the capability with the status Available. The other route, Managed Agents, carries it as a Beta. The capability in both cases is called web domain restrictions, and it covers the `web_search` and `web_fetch` tools.